**`predefined_agents` / `predefinedAgents` / `PredefinedAgents`: when versions are set**

The list called `predefined_agents` is spelled `predefinedAgents` in Java and PHP and `PredefinedAgents` in C# and Go. It belongs to `subagents` or `workflows` in a Claude Managed Agents (beta) agent's `multiagent` block and names other agents. The version of each named agent is set when the listing agent is created. It is set again whenever an update to the listing agent includes that list.